The interval [5, 150] % covers three lung function measures, FEV1, FVC and DLCO, each expressed as percent predicted. Two lab measures have their own limits: [1, 200] mL/min/1.73m² for eGFR and [3, 20] % for HbA1c. None of these marks what is clinically normal; a number beyond them is almost certainly a unit or transcription error, to be flagged and kept. They are defaults in Anthropic's clinical-note-extract skill (anthropics/healthcare on GitHub) for schemas that give no `range`.